An engineer at a travel-booking startup wants to let Claude Opus 5.6 (`claude-opus-5-6`) operate a browser-based reservation tool, since computer use is one of the model's typical uses. Her manager asks a simple question before the build starts: how did Anthropic test this model for safety? So far she has collected only blog commentary and forum posts.

The document she needs is the system card. For Claude Opus 5.6, the system card records Anthropic's safety evaluations and its deployment decisions for the model, which gives her a first-hand account to forward:

https://www.anthropic.com/document/claude-opus-5-6-sonnet-5-6-system-card

It is separate from the announcement, the Claude Opus 5.6 launch post on anthropic.com, found at https://www.anthropic.com/claude-opus-5-6-and-sonnet-5-6. For a question about safety evaluations, the system card is the one to open.